**Once the app owner answers the agent's questions, what does the Claude Cookbook vulnerability detection agent do with them?**

The answers go into a second prompt, the interview prompt, sent in the same session as the draft threat model. This is the prompt in the April 22, 2026 recipe for the Python Claude Agent SDK and `claude-opus-4-7`, where `OWNER_ANSWERS` is a string holding the owner's replies:

```python
INTERVIEW_PROMPT = f"""\
The application owner has now answered your open questions:
{OWNER_ANSWERS}
Refine the threat model: update likelihood and impact in section 4 using the
owner's answers, resolve every item in section 5 that the answers cover, and
add any new threats the deployment context implies. Keep the same schema, then
write the refined model to `THREAT_MODEL.md` in this directory.
"""
```

Section 4 is the Threats table and section 5 is Open questions. The schema stays unchanged, and the file lands in the target directory.